Someone who has only a name, a company, a LinkedIn URL or an email for a lead may want the rest of that person's details: email, phone, title, information about the company, and suggestions for what to do next. Producing this full contact card is the purpose of enrich-lead, a skill in the partner-built Apollo plugin for Claude Code and Cowork. The file that defines it sits in anthropics/knowledge-work-plugins on GitHub, at `partner-built/apollo/skills/enrich-lead/SKILL.md`.